# Decision guide: full subject or Subject prefix for a Claude Tag access rule

When Claude Tag calls a system through Federated agent access, its identity token carries a `sub` claim that names one agent in one organization. The format follows the workload identifier specification of the IETF WIMSE working group:

```text
wimse://identity.anthropic.com/org/<your organization ID>/agent/<agent ID>
```

The organization ID starts with `org_`, and the agent ID starts with `cagt_`. Only letters, digits, `_`, and `-` appear in them, which rules out `/` and `:`. A rule can match the whole string or just the portion ending in `/agent/`, called the **Subject prefix**.

| | Subject prefix | Full subject |
| :- | :- | :- |
| Matches | Every agent in the organization | One agent ID |
| Where to find it | The **Connect a gateway**, **Connect an AWS role**, **Connect a Google Cloud identity**, and **Connect an authorization server** dialogs | The channel's **Advanced** tab in the console |
| If the agent ID changes because the Slack channel is shared with another Enterprise Grid workspace, or is unshared | Continues to match | Stops matching that channel's tokens |

**Choose the prefix** when any of the organization's agents may use the system and the rule should survive changes in channel sharing.

**Choose the full subject** when access is meant for a particular agent, and accept two limits. First, sharing or unsharing the channel can change the agent ID, which breaks the rule until it is updated. Second, one agent ID does not always mean one channel. Once a public channel is shared inside the Enterprise Grid, other sessions can use its agent ID, for instance sessions in other public channels shared the same way. A rule pinned to that subject accepts tokens from all of those sessions.